Claude 4.5 is the earliest model generation that gets on-demand loading of MCP tool schemas when Claude Desktop on 3P runs on Google Cloud's Agent Platform without a custom base URL. The feature behind that loading is MCP tool search, which Claude Desktop 1.49585.0 and later enable by default in this setup. An administrator choosing models for such a deployment should expect tool search to cover Claude 4.5 and the models after it.